QSS is Zoom's push-based source of Quality of Service data, as described by the Zoom plugin's rate-limits reference in Anthropic's knowledge-work-plugins repository. It streams telemetry via webhooks/WebSocket and pushes data 4-6 times per minute. The reference advises using it instead of polling for quality data, and says it reduces the need for Reports API polling.